Inside `usage`, a Claude API response reports `output_tokens_details.thinking_tokens`, the number of output tokens spent on thinking:

```text
usage.output_tokens_details.thinking_tokens
```

Output tokens cover Claude's full thinking, while the response displays only a summary of it or nothing, so this field accounts for a total that exceeds the visible text. It also helps confirm whether Claude thought at all, read together with any `thinking` blocks in `content`.